**Q: First dashboard from Claude is done. Add the other programs now, or wait?**

Wait until maintaining the first one feels effortless. The next step after creating an initial program dashboard with Claude is to get comfortable updating it regularly and let it become part of your quarterly routine.

Once those updates no longer take real effort, you can expand in any of three directions: additional programs, more sophisticated analysis, or audience-specific reports, such as a version aimed at grant officers or major donors. Taking on everything simultaneously is the pattern to avoid, because organizations that do so often give up when the work becomes overwhelming.